**`/users/{id}/notification_rules` in the PagerDuty REST API**

`GET/POST /users/{id}/notification_rules` exposes a PagerDuty user's notification rules. They are ordered, and each takes the form "after N minutes, notify via contact method X at urgency Y." The pagerduty-api skill reference in Anthropic's claude-tag-plugins repository calls these rules the ground truth for "why didn't I get paged." The contact methods themselves, which cover phone, SMS, email and push, are at a separate path.

```
GET/POST /users/{id}/notification_rules
GET/POST /users/{id}/contact_methods
```